The Spend limits page in the Claude Console is where an organization views its Claude API spend limits. A spend limit is the maximum monthly cost for API usage, and each usage tier has one. The page is located at `https://platform.claude.com/spending/spend-limits`, separate from the Console page that shows per-minute rate limits.